Safety checks can end a Messages API response before any output or partway through it, setting `stop_reason` to `refusal`. One platform's availability list for these classifier refusals draws on four model families and leaves out Claude Mythos entirely. It covers Claude Fable 5.2, 5.1 and 5, Claude Opus 5.6, 5.5 and 5, Claude Sonnet 5.6 and 5.5, and Claude Haiku 5.5, nine models in all. That platform is Claude Platform on AWS.